**My agent calls tools through the SDK. Is resumption a drop-in for that?**

*I assumed that I'd enable the beta and leave the tool handling as it is.*

Review it first. Resumable Messages (beta, header `resumption-2026-10-08`) on Claude Platform has special-case rules for use through the SDK and for use with tools. Its troubleshooting fixes also replace other features' steps for the same stop.

Tools need care in a few places. Retrying a resuming request can run server tools again. A request with no resumption token whose `messages` ends in a server tool call or result gets a 400 error, `resumption_token_required`. To continue without a token through a new `user` message, start it with a `tool_result` for each `tool_use` block, apart from skipped calls, and remove each `server_tool_use` or `mcp_tool_use` block that has no result and isn't skipped.